**Q: We have two projects coming up. One is a chatbot where we want to control every step of the loop, and the other is a research job that runs in the background for ages. Same Anthropic product for both?**

Probably not, because Anthropic offers two ways to build with Claude and your projects fall on opposite sides.

For the chatbot, use the Messages API. It gives you direct model prompting access and is the best fit for custom agent loops and fine-grained control.

The background job suits Claude Managed Agents, which is in beta. It is a pre-built, configurable agent harness that runs in managed infrastructure, and it is best for long-running tasks and asynchronous work. Pick by asking whether you want to write the loop yourself or configure one that already exists.